Read-only access to the portfolio connector is held by a single tier of the Valuation Reviewer managed-agent template in Anthropic's anthropics/financial-services repository; the other two tiers, `package-reader` and `publisher`, have no connectors. The tier with that access carries four tools, `Read`, `Grep`, `Glob` and `Agent`, and has no contact with the untrusted GP documents. It is listed as `valuation-runner` / Orchestrator.